A solo general counsel knows that the parent company provides staff time to its subsidiaries, lets them use its trademarks and lends them cash, yet only some of this is written down. He wants a starting list of which relationships need paperwork.

Written arrangements between related entities are intercompany agreements, and the entity-compliance skill in Anthropic's claude-for-legal corporate-legal plugin looks for gaps in them during its health audit, run with `/corporate-legal:entity-compliance --audit`.

The check depends on the practice profile stored at `~/.claude/plugins/config/claude-for-legal/corporate-legal/CLAUDE.md`. If that file marks intercompany agreements as partial or no, the audit flags which entity relationships likely need agreements, such as parent-subsidiary services, IP licenses and loans. The status from the profile appears under the report's "POTENTIAL GAPS" heading. The flags describe what is likely needed, and he reviews them as drafts.